"Add export to the reports page," a startup founder types into Claude Code. What returns exports the wrong columns in the wrong format, and she spends three rounds explaining what she meant.

The fix that the Claude Code team recommends comes before the handoff: write a detailed spec. A spec is a written description of what should be built, and a detailed one reduces ambiguity. The more specific the instructions are, the better the output.

Her request could instead read:

```
Add a CSV export button to the reports page. Include the date,
customer and total columns, in that order. Respect the active date
filter. Disable the button when the table is empty.
```

Each sentence settles a question that her one-line request left open, so Claude Code has less to guess when she hands the work off.